`/summarize`, a slash command of the research-agent demo in Anthropic's GitHub repository anthropics/claude-agent-sdk-demos, fixes the structure of the summary that Claude writes from the research notes. Six parts are required, numbered in this order: Executive Overview, Key Insights, Detailed Findings by Topic, Contradictions and Uncertainties, Knowledge Gaps, and Source Quality Assessment.